Dispatchers for a school bus company use an agent built on the Claude API to reassign routes when a driver calls in sick. To learn what changed, the developer wrote a script that stitches raw tool logs into a clumsy report, because the agent itself often says nothing between actions.

A prompt instruction can do that job. Claude's latest models are less verbose than previous models and might skip a verbal summary after a tool call, going straight to the next action. When an application needs more visibility into that work, ask for a recap:

```text
After completing a task that involves tool use, provide a quick summary of the work you've done.
```

Some models have their own update habits. Claude Fable 5.1 and Claude Fable 5.2, for example, can write few progress updates during long tool use and should be asked for those explicitly.